A new account executive at a packaging manufacturer receives a prospect list full of names and work emails. Curious, she asks her manager where all of it came from and how anyone could know a stranger's work address.

The list was built with Enrichley, a plugin for Claude that finds, enriches and validates B2B (business-to-business) leads. Enrichley states that its business contact data comes from third-party B2B data partners and from public sources. The public sources it names include company websites, business registries and professional profiles.

For the addresses, Enrichley describes a two-step method in its Email Finder feature. Email Finder derives likely work emails from people's names and their company domains, and then it checks them. Enrichley says it charges only for verified emails.